**Decision guide: who should get Claude Console access on Claude Platform on AWS?**

The IAM action `aws-external-anthropic:AssumeConsole` lets a principal open the Claude Console for its Claude Platform on AWS organization. Sign-in starts from the service page in the AWS Console and runs through the AWS Console federation flow. The action has no API route and does not bind to a workspace ARN, so it is granted with `Resource: "*"`.

**May this person see the whole organization?** If not, withhold `AssumeConsole`. A session spans the organization and is not confined to one workspace. Some Claude Console pages skip IAM action checks, and on them both roles, Admin and Developer, show organization-wide usage, cost and rate limits regardless of the principal's IAM policies.

**Will the person hold the Admin role?** Admin adds more reach. It shows request metadata on the **Logs** page, and an Admin session can change settings that IAM does not govern, including spend limits for the organization and for each workspace. The grant suits only principals who may both see and act on the entire organization.

**Does the person need only usage or cost numbers?** The Usage and Cost Analytics API has its own actions. `ListAccountUsage` covers `GET /v1/organizations/analytics/usage`, and `ListAccountCost` covers `GET /v1/organizations/analytics/cost`. They are account-scoped and take `Resource: "*"`, because a workspace ARN has no effect on them.

**Is the need really to call the API with a key?** That is a different routeless action, `CallWithBearerToken`. It allows API key (bearer token) authentication instead of AWS SigV4 and is granted together with the route-mapped actions the key holder needs.